When an organization registers an external OIDC identity provider so that federation rules can trust it for workload authentication, the result is a federation issuer, and the Claude API logs the event as a compliance activity. The entry gives the provider's address in `issuer_url`, identifies the issuer with a tagged ID such as "fdis_..." in `federation_issuer_id`, and also carries a `jwks_source` field. To find these entries in the output of `GET /v1/compliance/activities`, look for the type `platform_federation_issuer_created`, whose object is `PlatformFederationIssuerCreated`.